**Q: Filling in a per-model table of UI automation tools for our platform team. What goes in the Claude Sonnet 5 row?**

The row has three identifiers. Two are for computer use, the capability that lets the model operate a user interface: Claude Sonnet 5 supports the `computer_toolset_20260801` toolset and the `computer_20251124` tool version, so either one can be listed. The third is `browser_toolset_20260801`, the browser use tool, which Claude Sonnet 5 supports for tasks that take place inside webpages.

| Purpose | Identifier on Claude Sonnet 5 |
|---|---|
| Computer use (toolset) | `computer_toolset_20260801` |
| Computer use (tool version) | `computer_20251124` |
| Browser use, inside webpages | `browser_toolset_20260801` |